While the approval server at a freight-forwarding firm was down and Claude had stopped calling it, a developer edited the message shown to blocked employees. The server is healthy again, but an hour later no requests have reached it.

The edit is the cause. In Inference hooks for Claude Enterprise, sustained failures of the AI security server trip a circuit breaker that stops enforcement. Normally Anthropic starts sending background test requests 3 minutes after the trip and resets the breaker on a valid verdict. That automatic recovery runs only while the Inference hooks settings are unchanged since the trip. Changing any setting afterward, and rotating the signing secret counts as a change, ends the recovery checks, so the breaker no longer resets by itself.

Waiting longer won't help. With the server fixed, someone holding the **Owner** or **Primary owner** role must turn **Enforce verdicts** back on.